**Q: To look up a competitor through QuickDesign's MCP tools, I need the brand name typed exactly, accents included, right?**

No, the search is more forgiving than that. The tool is `quickdesign_spy_search_brands`, which searches QuickDesign's Spy Brands library (its competitor ad library) by name. The quickdesign skill describes it as diacritic-insensitive, so accent marks don't have to match, and as prefix/suffix-tolerant. Its listed cost is 0. This tool also stands apart in the skill's MCP tool table: of the 10 tools there, it is the only one whose name doesn't carry the "(Phase 2)" label. The other nine, including the remaining Spy Brands tools, are all marked that way.